A volunteer board member at a small animal rescue suggests saving time by sending the same template email to every funder contact. The director, Amir, has a feeling this is a mistake but struggles to explain why.

The grant-rfp-writer skill in Anthropic's Small Business plugin states the case in one sentence: "A program officer relationship is a real asset for a nonprofit, and correspondence that reads as boilerplate wastes it." The program officer is the rescue's contact at the funder, and boilerplate is generic stock text that could have come from anyone.

The skill's practical answer is that correspondence with a program officer, along with cover letters and question submissions, should draw on the shared voice profile. Messages written that way are meant to sound like the organization itself and not like a proposal shop.